A feature in a tutoring company's app works on the developer's own laptop but fails for a tutor who runs a different release of Zoom. The developer wonders how her code could know in advance what it is allowed to call. The Zoom plugin's zoom-apps-sdk migration guide, in the GitHub repository anthropics/knowledge-work-plugins, explains the likely cause: not all Zoom Apps SDK APIs are available in all Zoom client versions. Its instruction is to always check at runtime.

The call `zoomSdk.getSupportedJsApis()` returns an object with a `supportedApis` list, and the app tests that list for the API's name before using it. Here the check is for `authorize`:

```javascript
const { supportedApis } = await zoomSdk.getSupportedJsApis();

// Check before using an API
if (supportedApis.includes('authorize')) {
  await zoomSdk.authorize({...});
}
```

She applies the same `supportedApis.includes(...)` test to the API behind the tutor's failing feature.